# How to collect prompts without Claude's responses in Claude Desktop on 3P

In Claude Desktop on 3P (third-party deployments), the `otlpContentCapture` key, available since 1.15962.0, lists the content categories sent unredacted to your OpenTelemetry collector. The categories are `userPrompts`, `assistantResponses`, `toolDetails` (tool inputs, like a web search query), `toolContent` (tool outputs, like page text) and `rawApiBodies` (request and response bodies). `userPrompts` covers what users type and Claude's responses too, so selecting it alone does not give you prompts only. Follow these steps instead.

1. Update every device first. An older version keeps sending responses.
2. Include `userPrompts` in `otlpContentCapture` and omit `rawApiBodies`:

   ```json
   ["userPrompts"]
   ```

3. In the highest-priority Claude Code managed settings, add `OTEL_LOG_ASSISTANT_RESPONSES` with the value `0` to the `env` block. A per-user Windows registry policy is the wrong place for it.
4. In those same settings, set `parentSettingsBehavior` to `"merge"`. Without that value, Claude Code can drop Claude Desktop's restrictions.

The Claude Code managed settings then contain:

```json
{
  "parentSettingsBehavior": "merge",
  "env": {
    "OTEL_LOG_ASSISTANT_RESPONSES": "0"
  }
}
```

One kind of user text sits outside this list. If you enable `rateChatsEnabled` (since 20.10192.0), users can rate Claude's responses in the Claude tab, and each rating reaches the collector as `custom3p_reply_rated`, naming the user as other events do. Whatever the user typed in the rating is sent no matter which categories `otlpContentCapture` contains.